**How to combine a server tool and a client tool in one Go request**

Suppose Claude should look something up on the web and then edit a local file. With the Anthropic Go SDK this takes two Anthropic-defined tools that run in different places.

**1. Declare both.** Web search's union field repeats its struct name. The text editor's field drops the leading `Tool`:

```go
tools := []anthropic.ToolUnionParam{
    {OfWebSearchTool20260318: &anthropic.WebSearchTool20260318Param{}},
    {OfTextEditor20250728: &anthropic.ToolTextEditor20250728Param{}},
}
```

**2. Know which half is yours.** The server executes web search, as it does code execution. The text editor, like bash, is client-executed, so your program handles its `tool_use` blocks.

**3. Record every response.** Call `resp.ToParam()` to convert the `Message` into a `MessageParam` and append it to the history. A server-side tool that hits its iteration limit stops with `anthropic.StopReasonPauseTurn`; re-send the request to continue, with a cap on the number of resumes.

**4. Run local tools only on a tool stop.** Compare `resp.StopReason` with `anthropic.StopReasonToolUse` and leave the loop on any other value.

**5. Answer the calls.**

```go
results := []anthropic.ContentBlockParamUnion{}
for _, block := range resp.Content {
    switch variant := block.AsAny().(type) {
    case anthropic.ToolUseBlock:
        out, failed := applyEdit(variant.JSON.Input.Raw()) // your code
        results = append(results,
            anthropic.NewToolResultBlock(block.ID, out, failed))
    }
}
if len(results) == 0 {
    break
}
messages = append(messages, anthropic.NewUserMessage(results...))
```

`AsAny()` exposes the concrete variant behind each `ContentBlockUnion`, and `Raw()` hands over the input as a JSON string that `applyEdit` can pass to `json.Unmarshal`. The third argument of `NewToolResultBlock` is `isError`. `NewUserMessage` is variadic and wraps all the `tool_result` blocks as one user turn.